Every click from Mei's agent lands up and to the left of its target. She sends Claude half-size captures of a lab instrument's control PC and forwards the click positions to the machine unchanged.

With the beta computer toolset (`computer_toolset_20260801`) in the Anthropic Python SDK, every coordinate that reaches the driver from a model such as `claude-sonnet-5-6` is in pixels of the full screenshot. It is not in pixels of the display, and not in pixels of a `zoom` image either.

Mei's `BetaAbstractComputerToolset20260801` subclass has three jobs. It scales incoming coordinates to display pixels, so with half-size captures `[640, 360]` becomes `[1280, 720]` on the display. It converts the other way for `cursor_position`, reporting screenshot pixels rounded to `int`. It also keeps the capture size fixed for the whole session.